**Review comments on a team's Claude Code channels setup notes**

A teammate drafted these steps for using Claude Code channels (research preview MCP servers that push messages into a running session) on a Mac:

```text
1. Shell:   claude --channels plugin:imessage@claude-plugins-official,plugin:fakechat@claude-plugins-official
2. Shell:   add --dangerously-skip-permissions on every machine
3. Prompt:  /imessage:access allow 5551234567
```

**The install step is missing.** Before enabling iMessage, run this at the Claude Code prompt, pick **Install for you (user scope)** so it is available in all projects, and wait for `Plugin is now active.`:

```
/plugin install imessage@claude-plugins-official
```

Fakechat, the localhost demo channel, needs its own install.

**Line 1 uses the wrong separator.** `--channels` accepts several plugins separated by spaces:

```bash
claude --channels plugin:imessage@claude-plugins-official plugin:fakechat@claude-plugins-official
```

**Add a fallback for database access.** The iMessage server reads the protected Messages database. When macOS shows no access prompt, or someone clicks Don't Allow, the fix is to add the terminal under **System Settings > Privacy & Security > Full Disk Access**. Otherwise the server quits immediately with `authorization denied`.

**Line 2 is too broad.** `--dangerously-skip-permissions` is meant for unattended use in environments you trust. It bypasses most prompts, not all of them: the actions that no mode auto-approves still apply.

**Line 3 needs a country code.** Handles are `+country` phone numbers or Apple ID emails like `user@example.com`, so write `/imessage:access allow +15551234567`. This step matters only for other contacts, since the iMessage channel passes your own messages and nobody else's by default.